**`bedrock-payments` and `bedrock-shared`: a per-team upstream layout**

In this `gateway.yaml` layout for the Claude apps gateway (Claude Code v2.1.314 or later on every replica), `bedrock-payments` is a team's upstream, or inference destination. It has its own `name`, an `assume_role` role in the team's AWS account, and a `groups` list naming the team's identity provider group. Further teams get entries of the same shape. `bedrock-shared` has no `groups`, so every developer can use it, and it goes at the end.

```yaml
upstreams:
  - name: bedrock-payments
    provider: bedrock
    region: us-east-1
    auth: {}
    assume_role:
      role_arn: arn:aws:iam::111111111111:role/claude-gateway-bedrock
    groups: [payments-eng]
  - name: bedrock-shared
    provider: bedrock
    region: us-east-1
    auth: {}
```